Planning a bulk export of documents from Claude projects, Ingrid wants to estimate how much storage the text will take. She tried counting characters in a few samples, but that meant downloading them first, and she wants a figure in bytes.

The Get project document metadata endpoint in the Claude API compliance set reports this directly. The response to `GET /v1/compliance/apps/projects/documents/{document_id}/metadata` includes `size_bytes`, a number giving the size in bytes of the document content when encoded as UTF-8. The call returns no content body, so she learns the size without transferring the text.

Ingrid can request the metadata for each document ID, add up the `size_bytes` values, and then pull the text itself from `GET /v1/compliance/apps/projects/documents/{document_id}` once she has allotted the space.